While chasing a prompt cache miss in a real-estate listing assistant, a developer adds the `diagnostics` object to the sixth request of a Claude API conversation only. The reply says `previous_message_not_found`, and she wonders whether the chat history is damaged.

That result says nothing about the history. In cache diagnostics, the opt-in server-side comparison of consecutive requests offered on some platforms, both `previous_message_not_found` and `unavailable` mean that no comparison took place.

`previous_message_not_found` usually has one of three causes: the previous request omitted the `diagnostics` object, it ran in a different workspace, or it is too old. Her case matches the first. The fix is to include `diagnostics` on every request, starting with `previous_message_id: null` and then passing the previous response's `id` each turn. Later turns can then name the divergence in `diagnostics.cache_miss_reason.type`.